**How `get_team_members` looks inside Claude's code**

`get_team_members` is a developer-defined tool that lists a department's employees in the Claude Cookbook's November 24, 2025 example of programmatic tool calling (PTC). PTC is the Claude API beta (`advanced-tool-use-2025-11-20`) that lets Claude call tools from code in the code execution environment. In the Python that `claude-sonnet-4-6` wrote for the example, this tool was called like the developer's other tools: as an async function taking a single dict of inputs. It returned a JSON string, which the code parsed with `json.loads`.

```python
team_members_json = await get_team_members({'department': 'engineering'})
team_members = json.loads(team_members_json)
```